Keiko maintains three copies of the same credential script, one per regional office, differing only in the region name hard-coded at the top. She wants one script that is told which office it serves.

In Claude Desktop on 3P, the third-party mode of Claude Desktop, `inferenceCredentialHelperArgs` ("Helper script arguments", since version 2.110.0) passes arguments to the credential helper, the executable set in `inferenceCredentialHelper`. It is a string array with one argument per entry, passed in order:

```json
["--office", "osaka"]
```

Unset, the script runs with no arguments. Keiko should not pass a password this way: secrets do not belong in arguments, because the diagnostic report and other processes on the device can see them. The key is consent required, so a bootstrap-delivered value waits for user approval unless machine-scoped device management set that server's address or `trustBootstrapDelivery` overrides the default.